**Is per-team routing in the Claude apps gateway a Bedrock-only thing? We're on Google Cloud.**

No. The `groups` key, which limits an upstream in `gateway.yaml` to developers in the identity provider groups you list, is accepted by every provider the Claude apps gateway supports. You can put it on an upstream for a Google Cloud project just as you would on one for an AWS account. The constraint to check is the version: `groups` requires Claude Code v2.1.314 or later, and the requirement applies to every gateway replica. If you run several replicas, upgrade all of them before you add the key.